"Tell Claude where things live, once" is the setup pattern taught in the Claude Academy tutorial "Claude for nonprofits in action: getting started." Under this pattern, a user asks Claude to learn where the organization keeps everything, and does so a single time. Claude saves what it learns to memory as a map, meaning a record of where things are kept, and later tasks draw on that record. The tutorial's example is an operations lead whose grant report Claude drafts weeks after the setup.